**I'm coordinating Product, HR and Marketing for our Claude Cowork trial. What does Anthropic suggest each of them try first, and how would we tell if it's working?**

Anthropic's guide "Deploying Claude across your organization" gives one first use case per function. Product drafts PRDs from customer feedback and analytics, with time to first reviewable draft as the measure. HR drafts performance reviews from a rubric and manager notes, and tracks cycle completion rate and manager time per review. Marketing goes from a campaign brief to an asset draft checked against brand guidelines, measuring concept-to-review time and rounds of revision. The guide frames each one as a single, real deliverable that Claude produces against actual files and systems.